**One property, two consequences: state and retention in Claude Managed Agents**

Claude Managed Agents, Anthropic's managed harness for autonomous Claude agents, treats a session (a running agent working on a task) as a stateful resource. That property explains both a convenience and a limit.

**The convenience.** A session does not forget between interactions. Its filesystem persists, and so does its conversation history. The service also stores the events exchanged between your application and the agent, and you can retrieve that event history in full.

**The limit.** Stored state is retained data. A session's transcript remains until you delete it, so Managed Agents is not eligible for Zero Data Retention (ZDR). One exception exists: self-hosted Managed Agents under Legacy ZDR.

Two options include the word "self-hosted", and they are easy to confuse:

| Option | What moves to your infrastructure |
| --- | --- |
| Self-hosted sandbox | The sandbox where sessions execute, selected in the environment instead of the Anthropic-managed cloud sandbox |
| Self-hosted Claude Managed Agents | The whole Managed Agents service |

The self-hosted sandbox serves compliance or data-residency requirements that call for execution on infrastructure you control. The ZDR exception names the second row, and only under Legacy ZDR.

**Where to confirm behavior.** Managed Agents is in beta, identified by this header on raw HTTP requests:

```
anthropic-beta: managed-agents-2026-04-01
```

It is offered on the Claude API and on three other platforms: Amazon Bedrock, Claude Platform on AWS and Claude Models on Google Cloud (Anthropic managed). Those three differ from the Claude API in some features and in session behavior. Check the platform-specific differences before assuming that a session there acts as it would on the Claude API.